# Textbook passage: what an organization's status decides about Claude Fable 5.2 and Claude Mythos 5.2

Three properties of the calling organization or account, none of them set in a request body, affect how these two models can be used.

**Verification.** Claude Fable 5.2 asks for none on the Claude API, where any customer can send `claude-fable-5-2`. Claude Mythos 5.2 is reserved for organizations that have passed one of Anthropic's verification programs, of which the Cyber Verification Program is an example. The way in is an application to the program that matches the use case, or a conversation with the account team. Changing clouds does not lift the restriction. Claude in Microsoft Foundry, where both models run on Anthropic infrastructure, and Claude Models on Google Cloud, in its Anthropic managed and Google managed forms, offer `claude-fable-5-2`, but they offer `claude-mythos-5-2` to verified organizations alone.

**Data retention.** Both models are Covered Models, and both require 30-day data retention. An organization under legacy zero data retention (Legacy ZDR) has access to neither unless Anthropic expressly authorizes it.

**Account identity.** A thinking block is the part of a response that holds the model's reasoning and is sent back in later turns. Blocks from Claude Fable 5.2 or Claude Mythos 5.2 work only in the account that produced them or in an account linked to it. If some other account submits one, the API removes it before it reaches the model, and the request still succeeds. Two platforms can report the removal: the Claude API and Claude Models on Google Cloud (Google managed). There, a request carrying the `thinking-binding-controls-2026-08-01` beta header gets a response whose `input_transformations` lists every dropped block with `reason: "organization_binding_mismatch"`.